**Q: I want my Bedrock agent to fetch URLs that show up in search results, but not URLs found in pages it already fetched. How do I say that in Terraform?**

Set an `only` list. In the Anthropic Terraform provider's `anthropic_beta_bedrock_agent` resource, `web_fetch.url_sources.server_tool_results` decides which of the `web_search` and `web_fetch` tools' results contribute URLs that may be fetched. Its `only.tools` list names the tools whose results contribute.

```terraform
url_sources = {
  server_tool_results = {
    only = { tools = [{ name = "web_search" }] }
  }
}
```

The list takes between 1 and 128 entries, each with a different name, and each name must be "web_search" or "web_fetch". An empty list is rejected. To allow no tool's results at all, use `none` in place of `only`.